While her laptop slept, a backend developer's remote task read several files without trouble, then failed on one edit. The file was inside a folder her company permits, so she can't see why the edit was blocked.

Her Claude Desktop SSH remote session has `allowedWorkspaceFolders` set. On a Linux or macOS host, a Claude Code engine started by Claude Desktop 6.6395.0 or later can check paths itself when Claude Desktop doesn't answer. A call inside the allowed folders then goes on, subject to the list's read-only entries and the session's permission mode, and a call outside them fails.

One more rule applies: in a session that runs in its own git worktree, an edit outside that worktree fails too. She should check whether the file is covered by a read-only entry or lies outside her session's worktree.